**Q: New to this. Can Claude Desktop on 3P get its credential from a program of ours instead of a fixed key?**

Yes. Claude Desktop on 3P (third-party mode) supports a credential helper: an executable that prints the inference credential and, optionally, headers to add to every model request. Set `inferenceCredentialHelper`, labeled "Helper script" in the app, to the absolute path of that executable. The key is a string and has existed since version 1.2581.0. If a bootstrap server delivers the value, it applies only after the user approves it, unless machine-scoped device management set that server's address; `trustBootstrapDelivery` overrides that default. Values from an MDM profile, the local configuration file or the Enterprise Admin Console need no approval.